Unified Claude on Team plans draws on each member's seat allowance, and not every kind of work draws on it equally. According to Anthropic's changelog, tasks that run code or work with files can use more of that allowance than a quick chat does. Such tasks are the ones that Claude continues in the cloud within the same conversation, since Unified Claude joins chat and Claude Cowork together.